A meal-planning service requests weekly menus as JSON from Claude through an official OpenAI SDK, setting `response_format` with a schema. Some responses stop mid-object, and the developer has written a loop that resends until one parses.

Claude's OpenAI SDK compatibility layer calls for a bounded procedure instead. When a request with `response_format` ends with `finish_reason: "length"`, the JSON can be cut short or missing entirely. He should discard that output and send the request again with a higher `max_tokens` or `max_completion_tokens`.

If the retry also ends with `finish_reason: "length"`, he should stop resending. On models later than Claude 5.5, this value can also mean that the response doesn't match the schema. The next step is to compare the prompt with the schema and confirm that both ask for the same keys and values, such as the same day names and meal fields.